**Semgrep plugin: MCP server connection**

The Semgrep plugin for Claude Code connects to Semgrep's MCP (Model Context Protocol) server. Through that connection, Claude gains access to Semgrep's full analysis capabilities. The plugin's marketplace listing names three capabilities among them: SAST, which stands for static application security testing; SCA, which stands for software composition analysis; and secrets detection.